**Is listing a server under `mcpServers` all it takes to hook a Managed Agents agent up to MCP in PHP?**

It's half of the setup. With the Claude PHP SDK, you declare the server in `mcpServers` and also add an MCP toolset to `tools`. The toolset's `mcpServerName` matches the server's `name`. Both classes are in the `Anthropic\Beta\Agents` namespace.

```php
use Anthropic\Beta\Agents\BetaManagedAgentsMCPToolsetParams;
use Anthropic\Beta\Agents\BetaManagedAgentsURLMCPServerParams;

$agent = $client->beta->agents->create(
    name: 'GitHub Assistant',
    model: 'claude-opus-5-6',
    mcpServers: [
        BetaManagedAgentsURLMCPServerParams::with(
            name: 'github',
            url: 'https://api.githubcopilot.com/mcp/',
        ),
    ],
    tools: [
        BetaManagedAgentsMCPToolsetParams::with(mcpServerName: 'github'),
    ],
);
```

This form needs PHP SDK 1.0.0 or later, because earlier versions require a `type:` argument on most `::with()` calls. No authentication goes in the agent. Put credentials in a vault and attach it to the session.